**`spend limit reached` in Claude Code**

The lowercase message `spend limit reached` appears in Claude Code when you connect through a Claude apps gateway and have reached a spend cap that your gateway operator set. It looks like this:

```text
spend limit reached · resets Nov 30, 4pm (America/Los_Angeles)
```

While the cap is in effect, the gateway blocks your requests. The block lifts when the operator raises the cap, or when the cap resets, provided the cap is above $0.